**Which events must my batching layer keep apart?**

*We queue outgoing events and flush them as one request. For Claude Managed Agents sessions with async tools, are there combinations I should split?*

Yes, when the session is at `requires_action`. In that state, a request that carries a `user.message` event gets a 400 if it also carries `user.interrupt` or `user.define_outcome`. The two cases have different fixes. An interrupt needs a request of its own, so your queue should flush it separately. An outcome is a matter of order: answer the calls first, and define the outcome afterward. Managed Agents is in beta, under the header `managed-agents-2026-04-01`.